The Files API of Claude Platform, which lets a program upload files and reference them in message requests, is out of beta. In the Claude API Go SDK it is reached through `client.Files`, and calls carry no beta header. That access path needs version 1.65.0 or later of the Go SDK. Code written during the beta sent the header `files-api-2025-04-14`; current code leaves it off.

```go
meta, err := client.Files.Upload(ctx, anthropic.FileUploadParams{
    File: anthropic.File(f, "upload_me.txt", "text/plain"),
})
```

Here `f` is an open file, and nothing in the call opts in to a beta.